When is it time to read the output of a batch job on the Claude API? A Message Batch (an array of Messages API requests created in one call) is ready after it has been processed, and the batch signals this through the check `.processing_status === 'ended'`. With that condition met, the Anthropic TypeScript SDK opens the results through `client.messages.batches.results(batch.id)`, where `batch` is the object returned when the batch was created.